**Hyperlinked claims in earnings-preview-single**

The earnings-preview-single skill in the S&P Global plugin (Anthropic's financial-services repository) requires every factual claim in its HTML report, numeric or qualitative, to be an `<a class="data-ref">` tag that links to the claim's appendix entry. No fact should appear without a traceable source in the appendix. The skill's example for a number is:

```html
<a href="#ref-1" class="data-ref">$152.3B</a>
```